A support engineer has a pile of HTTP logs from a customer whose AI application never gets past sign-in to a remote Model Context Protocol (MCP) server. He needs to know the expected order to find where it stops.

MCP's OAuth 2.1 authorization flow runs like this:

1. The client's request without a token gets a 401 with `WWW-Authenticate`.
2. The client fetches the Protected Resource Metadata, which lists trusted authorization servers.
3. It fetches the authorization server's metadata.
4. It identifies itself with a pre-registered ID or a metadata document.
5. It records the issuer and opens the authorization URL in a browser.
6. The user logs in and consents, and the redirect carries a code.
7. The client validates `iss`, the issuer value in the redirect.
8. It exchanges the code for an access token and repeats the MCP request with that token.